# Design Note: Where Each Piece of Claude Code Configuration Lives

**Context.** Our team runs Claude Code in three ways: interactively in terminals, in cloud sessions, and non-interactively through `claude -p`. This note assigns each kind of configuration a home.

**Decision 1: choose the level deliberately.** Claude Code accepts configuration per codebase, per subfolder, per user, or by enterprise-wide policy. Repository conventions go at the codebase level, and personal preferences stay with the user.

**Decision 2: no wrapper scripts.** Among Claude Code's dozens of settings and environment variables, any variable we need is declared in the `"env"` field of `settings.json`. We will retire the shell script that currently exports variables before launching `claude`.

**Decision 3: a setup script for cloud environments.** Claude Code cloud sessions and Claude Desktop allow a setup script that executes ahead of every new cloud session. Ours installs dependencies; such a script can also configure settings and set environment variables. One constraint matters: resuming a session skips the script, so nothing that must happen on resume belongs in it.

**Decision 4: explicit inputs for unattended runs.** Jobs using `claude -p` or the TypeScript or Python SDK will state their system prompt, MCP (Model Context Protocol) servers and settings directly, using flags such as `--system-prompt`, `--mcp-config` and `--settings`. That is usually preferable to the default search for local files.

**Decision 5: write `--bare` now.** The faster-starting `--bare` mode applies only when requested. The Claude Code team regards today's default as an oversight from the SDK's original design and plans to make `--bare` the default in a future version, so our jobs opt in with the flag in the meantime.